An indie game developer lets a build assistant search the project without interruption but wants a yes/no prompt before it runs shell commands. So far, a global mode plus a hand-written callback has handled this: `permission_mode` and `can_use_tool` in the Claude Agent SDK (`permissionMode` and `canUseTool` in TypeScript).

Claude Managed Agents (beta) sets approval tool by tool through `permission_policy`, spelled `permissionPolicy` in Java and PHP and `PermissionPolicy` in C# and Go. Three values exist: `always_allow`, `always_ask` and `auto`. Searching suits `always_allow`, and shell access suits `always_ask`, which lets the client review every call. When a call pauses for approval, the client sends a `user.tool_confirmation` event. Choosing `auto` hands evaluation to the server, and a call that the server judges safe runs without ever reaching the client, so it is the wrong choice for a guaranteed prompt. Amazon Bedrock deployments differ in parts.